**What exactly is a "user profile" in the Claude API?**

*I'm new to this and saw user profiles in the beta API. I assumed a profile always stands for one individual person. Is that right?*

Not necessarily. A user profile is a record of an entity that a platform serves through the Claude API. That entity can be an end-user of the platform's product, but it can also be a company that the platform resells Claude access to.

In API responses the record is a `BetaUserProfile` object with `"type": "user_profile"` and an `id` that starts with `uprof_`. The beta Update User Profile endpoint, `POST /v1/user_profiles/{user_profile_id}`, returns this object. A Messages, Message Batches or token counting request can be attributed to the entity by sending that `id` in the `anthropic-user-profile-id` header.